# Exercise: predict which hosts get through

This practice set covers cloud environments in Claude Managed Agents (beta). An environment configures the sandbox where an agent runs, and `limited` networking confines outbound traffic to approved hosts. Read this Python SDK call, then answer the questions.

```python
environment = client.beta.environments.create(
    name="pattern-practice",
    config={
        "type": "cloud",
        "networking": {
            "type": "limited",
            "allowed_hosts": ["example.com", "*.example.org"],
        },
    },
)
```

**1. Can the sandbox reach `www.example.com`?** No. A bare hostname matches one exact host, so `example.com` covers only itself.

**2. What about `docs.example.org` and `example.org`?** The first passes and the second does not. `*.example.org` matches every subdomain and leaves out the parent domain, which needs its own entry.

**3. Is `https://example.com:8443/v1` a valid entry?** No. `allowed_hosts` takes bare hostnames or wildcard patterns, with no URL scheme, port or path. Java and PHP call the field `allowedHosts`; C# and Go call it `AllowedHosts`.

**4. The agent declares an MCP server at `mcp.example.net`. What happens?** Creating the session fails with a 400 error. The call never sets `allow_mcp_servers`, so the field keeps its default of `false`, and neither entry matches that host. The outcome is the same when the MCP server is declared by an agent that this one can delegate to.

**5. Which two changes repair question 4?** Either add `mcp.example.net` to `allowed_hosts`, or set `allow_mcp_servers` to `true`, which permits outbound access to the MCP server endpoints configured on the agent on top of the listed hosts. That flag is spelled `allowMcpServers` in Java, `allowMCPServers` in PHP, `AllowMcpServers` in C# and `AllowMCPServers` in Go.